**Collecting finished Message Batch output in Python**

Subtitles for a cooking video channel were sent off to Claude for translation as one group of requests. Now the developer needs the translated lines, and a first draft of the script assumes that every item holds a reply.

A group submitted through `client.messages.batches` in the Anthropic Python SDK is a Message Batch. Its results can be accessed once it has been processed, which the batch signals with `.processing_status == 'ended'`. After that, pass the batch ID to `client.messages.batches.results()` and iterate:

```python
import anthropic

client = anthropic.Anthropic()
batch_id = "batch_abc123"

for entry in client.messages.batches.results(batch_id):
    if entry.result.type == "succeeded":
        print(entry.result.message.content)
```

Two separate checks are involved. The `'ended'` status concerns the whole batch, while `entry.result.type` concerns a single entry. The script reads `entry.result.message.content` for entries whose type is `"succeeded"`.